A coding assistant that stops often to wait for its user triggers many user turns, and Claude Opus 4.8 tends to reason more after them, which raises token usage. To get top performance and token efficiency together, redesign the product so users have to step in less often, and give it autonomous features, an auto mode being one example. Pair that design with the right model setting: for Claude Opus 4.8 in coding products, the effort parameter, which tunes intelligence versus token spend, should be `xhigh` or `high`.